Quiet hours are an optional Claude setting that adds light friction during time windows the user has set aside for something other than Claude. They do not block access to the app. A user who opens Claude in one of those windows can always continue. Quiet hours are in beta and are available on the Free, Pro, Max, and Ultra plans.